**Q: I run our Claude Team workspace and we're not ready to change how people work. If I just leave the combined chat-and-Cowork option alone, it stays off indefinitely, doesn't it?**

It does not. The option you mean is "Chat and Cowork unified," which enables Unified Claude, the single-conversation combination of chat and Claude Cowork. According to Anthropic's changelog, this setting turns on by default for Claude Team plans on December 1, 2026. The exception is when an admin selects "Keep disabled" before that date. Leaving it untouched therefore means it switches on, and members will then start conversations as a chat without choosing between chat and Claude Cowork. The setting lives in Organization settings > Capabilities.